**Q: So I wrote a deploy command for my Claude Code plugin, and the body just says to deploy to whatever environment the user types. It feels a bit loose. What should it do instead?**

Validate the argument before deploying. The examples in the command-development skill of the plugin-dev plugin (anthropics/claude-plugins-official) call it risky to use an unvalidated argument, and they contrast that form with a better one:

```markdown
# Risky - no validation
Deploy to $1 environment

# Better - with validation
Validate: !`echo "$1" | grep -E "^(dev|staging|prod)$" || echo "INVALID"`
Deploy to $1 environment (if valid)
```

Here `$1` is the command's first positional argument. The bash line accepts `dev`, `staging` or `prod` and echoes `INVALID` for anything else, and the command deploys only if the value is valid.